**Q: I'm setting up the Zoom Meeting SDK on CentOS 9. I think I have to turn on some extra package repositories before installing the XCB libraries. Is that right?**

That's right. For CentOS 9, the Meeting SDK Linux reference in the partner-built Zoom plugin for Claude (anthropics/knowledge-work-plugins) has a step labeled "Enable required repos (CentOS 9)". It uses dnf to enable the crb repository and then installs the epel-release and epel-next-release packages:

```bash
sudo dnf config-manager --set-enabled crb
sudo dnf install epel-release epel-next-release
```

In the reference's CentOS 8/9 instructions, this step follows the build essentials (cmake, gcc, gcc-c++) and comes before the XCB library install. Its label names CentOS 9 only.